**How to send a first request to Claude Opus 5.6 with the Python SDK**

Three arguments make up a basic call to the Claude Messages API: `model`, `max_tokens` and `messages`.

**Step 1. Make the call.**

```python
import anthropic

message = anthropic.Anthropic().messages.create(
    model="claude-opus-5-6",
    max_tokens=1024,
    messages=[{"role": "user", "content": "Hello, Claude"}],
)
print(message)
```

**Step 2. Leave out the sampling parameters.** Do not add `temperature`, `top_p` or `top_k`. From API version `2026-10-21` onward, any one of them produces a 400 error, whichever model you call. On older API versions, Claude 4.7 and later models and Claude Mythos Preview can also answer with a 400 error. Steer Claude through the wording of the prompt instead.

**Step 3. Look at what comes back.**

```json
{
  "id": "msg_01XFDUDYJgAACzvnptvVoYEL",
  "type": "message",
  "role": "assistant",
  "content": [{"type": "text", "text": "Hello!"}],
  "model": "claude-opus-5-6",
  "stop_reason": "end_turn",
  "stop_sequence": null,
  "usage": {"input_tokens": 12, "output_tokens": 6}
}
```

The reply has an `id`, the type `message` and the role `assistant`. It names the model, gives a `stop_reason` and a `stop_sequence`, and counts tokens under `usage` as `input_tokens` and `output_tokens`.

**Step 4. Notice the two shapes of `content`.** The request above sent a plain string. A request may use either a string or an array of blocks for `content`. The response offers no such choice: its `content` is an array of blocks, so the greeting sits inside a `text` block. Write your parsing code for an array even when you send strings.